Before applying AI agents to higher-stakes work like supply chain decisions or financial planning, an organization can begin with research and reporting, which reaches every function and every level. Succeeding there lets it show return on investment, develop in-house expertise and set up governance frameworks, which speeds later adoption. This case for research and reporting as a high-leverage place to start is made in the 2026 State of AI Agents Report, published on claude.com.